**Q: Oops, I only found the binder-gauntlet skill after my whole design campaign was done and the final set was chosen. Is there still a proper way to use it?**

There is. The binder-gauntlet skill in the anthropics/life-sciences repository covers this case directly with two instructions. Run the checks in the listed order on the final set of designs, and state in the dossier, the skill's markdown validation report, that it was applied post hoc, meaning after the fact. The skill's normal use is at every selection round, where results lead to designs being dropped or redesigned. A late run cannot steer rounds that have already happened, and the post hoc statement tells readers of the dossier that the checks came only at the end.